The email address support@ploy.ai and the site https://docs.ploy.ai/ are the support contact and the documentation, respectively, for a marketing plugin in the Claude marketplace. They belong to Ploy, the AI marketing platform that, by its listing's account, is used in Claude to build and improve a website, grow traffic, and turn more visitors into customers.